The ip-clause-review skill in Anthropic's ip-legal plugin measures an agreement's IP clauses against the team's practice profile, a file stored at `~/.claude/plugins/config/claude-for-legal/ip-legal/CLAUDE.md`. It flags four kinds of problem: assignment gaps, ownership ambiguity, license-scope issues, and IP warranty or indemnity problems. The output is a memo with findings for each clause, prioritized by risk, and it includes suggested redline language where a redline is appropriate.